**Scores survived, the proposer did not**

An interrupted tuning loop on a Claude-powered app can come back with every eval score intact and still be unable to resume properly. That happens when changes were being proposed by a separate, long-running session whose context vanished with it. To make that session recoverable, three things are kept in the flow directory: the traces it received, the scores it received and its reasoning behind each change. Together these are the proposer/analyzer's working artifacts.